# The plugin folder in a Claude plugin directory submission

A plugin submitted to the Claude plugin directory is defined by one folder, called the plugin folder. It is the folder that holds the manifest, `.claude-plugin/plugin.json`, and it may be the root of the repository or a subfolder. If the folder you submit in the developer portal at claude.ai/directory/manage has no such file, validation reports **No plugin.json**, a blocking finding. A blocking finding prevents submission until you fix the problem and validate again.

The boundary of this folder matters because people who install the plugin receive that folder and nothing else from the repository. Whatever the plugin runs must therefore live inside it. Most of the portal's checks read the plugin folder, although a few look at the rest of the repository too.

Two layout rules enforce the boundary. The first concerns paths. Every file used by a hook, an MCP server command, or a script belongs inside the plugin folder, and every component path in `plugin.json` has to point inside it. A manifest path containing `..` appears in the report as **Path climbs out of the plugin**. A path in a command or script that climbs out with `..` appears as **Command reaches above the plugin folder**. Both findings block.

The second rule concerns how content is committed. Everything the plugin loads must be a regular file or folder. A symbolic link, a Git submodule, or a Git LFS pointer file blocks submission at any place where the plugin loads it, and raises only a warning elsewhere. A script that a hook runs cannot be brought in through a symbolic link, so commit the script itself inside the plugin folder.